**Q: There are two IDs in the response after I upload a plugin version. Which is which?**

The prefix separates them. In the response from Create Plugin Version (`POST /v1/organizations/plugins/{plugin_id}/versions`) in the Claude Enterprise Plugins API, `id` identifies the version you just stored and `plugin_id` identifies the Plugin it belongs to. Here are those two fields from an example response:

```json
{
  "id": "pluginver_01KaZmQpRsTuVwXyZ2b4c6d8",
  "plugin_id": "plugin_01JyHfbRkZvD1gW7oTqXc3Ne"
}
```

The version's ID in this example starts with `pluginver_`, while the Plugin's starts with `plugin_`. When you upload another version later, the URL path takes the `plugin_` value.